**Architecture decision record: how our client rejoins a Claude Managed Agents session**

*Context.* Our Python service follows sessions through the Claude Managed Agents event stream (beta), using the context manager `client.beta.sessions.events.stream(session.id)`. A stream contains only the events emitted after it opens. When a connection ends and a new one begins, whatever the session emitted in the gap is absent from the new stream.

*Options considered.*

- **A new stream alone.** Rejected, since it misses the gap.
- **List the history, then open a stream.** Rejected, since an event emitted between the two calls could land in neither.
- **Open a stream, list the history, then tail with deduplication.** Accepted.

*Decision.* The stream opens first and buffers while the full event history is listed. Some events may then show up in both places, so event IDs from the history seed a set, and the live loop passes over any ID already in it.

```python
with client.beta.sessions.events.stream(session.id) as stream:
    history = client.beta.sessions.events.list(session.id)
    seen_event_ids = {past_event.id for past_event in history}

    for event in stream:
        if event.type == "event_start" or event.type == "event_delta":
            continue
        if event.id in seen_event_ids:
            continue
        seen_event_ids.add(event.id)
        # handle the event here
```

*Consequences.* The `list` call must stay inside the `with` block, and reviewers should reject changes that move it out. Each new live event joins `seen_event_ids` before it is handled. One extra duty applies to sessions that use async tools: the history can hold calls that still wait for our answer, and the reconnecting client has to answer them too.